**Project, personal and plugin commands compared**

Claude Code recognizes three homes for slash commands, which are reusable prompts stored as Markdown files. The location determines where a command is available and which label appears beside it in `/help`.

| Kind | Location | Available | Label in `/help` |
|---|---|---|---|
| Project | `.claude/commands/` | In that specific project | "(project)" |
| Personal | `~/.claude/commands/` | In all projects | "(user)" |
| Plugin | `plugin-name/commands/` | When the plugin is installed | "(plugin-name)" |

The three kinds also differ in purpose. Project commands are shared with the team and fit team workflows and tasks that belong to one project. Personal commands follow their author from project to project, which makes them the place for personal workflows and cross-project utilities. Plugin commands come bundled with a plugin and supply functionality specific to it.

The labels do not all repeat the name of the kind: a personal command is marked "(user)", and a plugin command's label carries the name of its plugin.

One caveat comes from the command-development skill in Anthropic's plugin-dev plugin. It calls the `.claude/commands/` directory a legacy format and says that new skills should use the `.claude/skills/<name>/SKILL.md` directory format instead. Both formats are loaded identically and differ only in file layout. The `skill-development` skill describes the preferred format.